Startup of Ji-woo's research agent is slow because it downloads every instruction file from a Model Context Protocol (MCP) server just to learn each title and summary.

The MCP Skills Extension (SEP-2640, a Final-status proposal created 2026-04-23) makes those downloads unnecessary. Each skill, a directory with a `SKILL.md`, appears in the `skills/list` result with a `frontmatter` field: the file's YAML frontmatter rendered verbatim as a JSON object.

```json
"frontmatter": {
  "name": "refunds",
  "description": "Process customer refund requests per company policy",
  "license": "Apache-2.0"
}
```

It holds every field the author wrote, not a curated subset. `name` and `description` are always there because the Agent Skills specification requires them, while `license`, `metadata` and fields added by future revisions pass through unchanged. Ji-woo's agent, the host, can build its skill registry from the listing alone without fetching any `SKILL.md`.